Kenji works on a web dashboard written in JavaScript and a sensor driver written in Rust, kept in separate folders. He wants a Claude Code session to record at startup which kind of project it has opened.

The hook patterns reference in plugin-dev, a plugin in Anthropic's anthropics/claude-plugins-official repository, gives an example `load-context.sh` script, run by a `SessionStart` hook:

```bash
#!/bin/bash
cd "$CLAUDE_PROJECT_DIR" || exit 1

# Detect project type
if [ -f "package.json" ]; then
  echo "📦 Node.js project detected"
  echo "export PROJECT_TYPE=nodejs" >> "$CLAUDE_ENV_FILE"
elif [ -f "Cargo.toml" ]; then
  echo "🦀 Rust project detected"
  echo "export PROJECT_TYPE=rust" >> "$CLAUDE_ENV_FILE"
fi
```

The script first changes into `$CLAUDE_PROJECT_DIR` and exits with status 1 if that fails. If `package.json` exists, it appends `export PROJECT_TYPE=nodejs` to `$CLAUDE_ENV_FILE`. Otherwise, if `Cargo.toml` exists, it appends `export PROJECT_TYPE=rust`. Because the Rust test is an `elif`, a folder containing both files is marked as Node.js.